A controller at an engineering consultancy closes the books each month by charge code. Every engagement has one, and she wants the firm's AI spending to line up with those codes instead of arriving as a single figure.

Anthropic's Claude changelog announced a feature for this on November 6, 2026: project tags, in beta for Claude Enterprise. An organization tags its Claude projects with charge codes or client-matter numbers and then sees most project spend grouped by tag. The word "most" matters for her planning, because some products aren't covered, among them the Claude API and Claude in Slack. The controller would ask an Owner to create the tag, have project editors set each project's charge code as its value, and read the grouped spend under Usage > Spend by project.